A company that builds a wedding-planning assistant is reorganizing its Claude workspaces by product line and intends to archive the original one once the new structure is ready. Dozens of planners call Claude with their own credentials, and the platform lead asks whether they would be affected.

They would be if the original workspace is the OAuth app's default. In Linked billing, part of the Claude Platform OAuth beta, each customer holds an OAuth access token that bills only that customer, and requests made with such a token run in the workspace set as the app's default. Archiving that workspace revokes every token in it, which would cut off all of those planners together.

Before archiving anything, the lead checks which workspace is set as the app's default and treats leaving it as a planned move.